**Leaf certificate names under srt's `network.tlsTerminate`**

`network.tlsTerminate` makes Anthropic Sandbox Runtime (srt) terminate TLS in its own process and mint a leaf certificate for each host name. The name normally comes from the server name in the client's ClientHello. The CONNECT target is used instead in three cases: the ClientHello has no server name, the name is not a plain DNS name (one with an underscore, for example), or `requireHostMatch` is set. With `requireHostMatch`, srt also answers `421` to requests whose server name does not match or cannot be read as a plain DNS name.